**Q: I'm new to health tech. Could a startup build a medical scribe on Claude, and what would the output look like?**

Anthropic says health startups can use Claude's Developer Platform to build products for medical scribing, chart reviews and clinical decision support. Its healthcare solutions page shows a sample of ambient scribing, meaning a clinical note generated from a visit recording. The data is illustrative.

The sample note covers the chief complaint, history, exam, assessment and plan, and lists two connectors used: ICD-10 (diagnosis codes) and NPI Registry (provider identifiers). Before signature it raises two review flags. The medication flag asks for the benzonatate dosage to be confirmed given the patient's history, and the billing flag asks for a check that the E/M level matches the documentation.